**My typed client models `predefined_agents` as an array of strings. A reviewer says that's too narrow for Claude Managed Agents. Are they right?**

They are. In a Managed Agents (beta) `multiagent_20261001` config, an entry in `predefined_agents` is a union of three forms:

1. A string ID, such as `"agent_abc123"`.
2. An object with `"type": "agent"` and an `id`, plus an optional `version`.
3. `{"type": "self"}`.

A single list can combine all three:

```json
"predefined_agents": [
  { "type": "self" },
  "agent_abc123",
  { "type": "agent", "id": "agent_def456", "version": 4 }
]
```

Mark `version` as optional in your type, because `{"type": "agent", "id": "agent_def456"}` is valid too. The list appears under enabled `subagents` or enabled `workflows` and holds up to 20 entries.